`voice-profile.md` in Anthropic's Small Business plugin covers the case where no sample of the owner's writing exists. Claude is told to say so plainly and to ask for three emails that the owner was happy with. The file adds "Do not guess." It explains that a guessed voice produces exactly the generic copy the owner came to avoid, and that the first draft is where trust in the skill is won or lost.